Before substantial work begins, one skill in the CoSens plugin for Claude directs Claude to fetch durable project, user and decision context from cosens. That skill is called recall. It handles retrieval, while saving short durable items is the job of a separate skill in the same plugin, named remember.